**Q: We've done a same-stack uplift with the Code Modernization plugin. Besides failing tests, what else would make the verify step send us back to the uplift command?**

Two more reasons lead `/code-modernization:modernize-verify` to name this as the next step, where `$system` is the system's name:

```
/code-modernization:modernize-uplift $system
```

One is a baseline that was typed by hand. The uplift command measures it again in its Step 4. The other is a silent delta that no test names, which gets a characterization test in the uplift command. Both are handled as reasons behind a PARTLY PROVEN or NOT PROVEN verdict, and Claude turns those reasons, in order, into commands. The same uplift command also covers an uplift's ordinary failing tests and differences.